Ingrid manages developer laptops at a healthcare-software vendor and blocks a retired tool server whose address contains a variable. On some machines that variable isn't set in the shell at all, only in the user's own settings, and she wants to know how her block gets its value.

In Claude Code v2.1.219 or later, entries in `deniedMcpServers`, the list of blocked MCP servers, expand variables from the environment Claude Code started with plus `env` values in managed settings. If a variable has no startup value and no `:-default` fallback, it fills from settings files outside the repository, such as user or managed settings. That filling only ever widens what the entry matches. A denylist `serverUrl` entry also keeps matching when expansion changes its scheme, host, or path scope, whereas Claude Code ignores an `allowedMcpServers` URL entry in that situation.